# Specification: an "origin" column for a Claude Tag settings dashboard

**Context.** The dashboard shows how Claude is configured in Slack channels. Its data comes from the Claude Tag API, a beta available to Claude Enterprise organizations only. Each channel is read with `include_inherited` set to `true`.

**Requirement 1: show value and origin side by side.** One channel read supplies both. The `settings` object gives the value in effect in the channel. The `sources` object says, setting by setting, which level supplied it: the channel, its workspace, the Slack defaults (organization-wide values set in claude.ai), or the built-in value.

**Requirement 2: give the two kinds of default different labels.**

| Source type | Label |
|---|---|
| `slack_default` | Set by our organization in Slack defaults |
| `default` | Built-in value, set at no level |

A shared label of "Default" would hide whether an administrator chose the value.

**Requirement 3: allow several origins for instructions.** Claude Tag joins the instruction text from every level, so `sources.instructions` is a list even when it holds one entry:

```json
"instructions": [{ "type": "slack_default" }],
"guest_policy": { "type": "default" }
```

The cell for `instructions` renders every entry. In the documented example response, `enabled`, `model`, `environment_id`, `guest_policy` and `reply_mode` each carry one source object, and their cells render one label.

**Requirement 4: highlight what our policy forbids.** The first two rules mark a channel whose guest policy is `allow`, and a channel where Claude is on although the organization has not approved it. Each highlighted row keeps its origin label, so the reader sees which level produced the finding.